**Q: I saw something about a new agent authorization standard from Anthropic. What is WAG, and when did it show up?**

WAG stands for Workload Authorization Grant. Anthropic introduced support for it on December 8, 2026. It is an open standard built on OAuth, and its purpose is to let agents reach tools and systems under a traceable identity, with access scoped to what the agent is permitted to do. Anthropic's stated rationale is that this gives enterprises more control over their agents and more visibility into them, which in turn makes it easier to scale agents securely. Anthropic co-authored the standard, and at the time of the announcement it was supported in beta in Claude Tag and Claude Managed Agents.